**Q: No containers here, the runner is just a process on a Linux box. Added an MCP server on the host, new sessions don't see it.**

Check two things: who ran the command, and whether you restarted. When a Claude Code self-hosted runner (public beta, Team and Enterprise plans) is a bare process, run `claude mcp add` with `--scope user` while logged in as the user the runner runs as:

```bash
claude mcp add --scope user sidecar -- /usr/local/bin/mcp-sidecar
```

Then restart the runner. It reads the host's configuration a single time, at startup, so a server added afterward stays invisible to sessions until the next start. Keep `--scope user`, since the runner doesn't seed servers saved in the default local scope.